**Retrospective: a discarded week of Claude model comparisons**

This illustrative retrospective follows a team migrating a document-summarizing app on the Claude API from an older model and prompt to a current model, aiming for lower cost at equal or better eval quality.

*What happened.* The team swapped models and kept the old prompt and request parameters. Its first config carried a dated budget-tokens shape of thinking configuration and did not run. That matches a measured migration, in which probes showed such a planted shape rejected outright, at the field level, on every current Claude model; it had to be re-authored before any comparison was possible. The team replaced it with the period-correct legacy form, the requests succeeded, and measurement began.

*Why the results were thrown out.* The period-correct form runs everywhere but inflates cost. That makes it worse than the rejected shape, since a crash demands a fix and a higher bill does not. The prompt was also dated. Newer Claude models follow legacy scaffolding more literally than older ones, so a swap judged under such a prompt can rank models wrongly and can even add cost. In the measured migration's arm with a heavily dated, extended prompt, the upgrade alone barely moved accuracy.

*Corrective actions.*

1. Run the `prompt-audit` procedure, a review of the existing prompt for dated content, before recording any number meant to be kept.
2. Check each request parameter against the current API surface, including parameters that raise no error.
3. Repeat the comparison afterwards.

The audit is cheap and runs once, and it removes noise from every comparison that follows it.